A school administrator has survey results for nine after-school clubs and plans to draw them as slices of a circle, or perhaps as a ring because it looks more modern.

The data-visualization skill, from the Data Analyst plugin in Anthropic's knowledge-work-plugins repository, advises against the pie chart here. It says to avoid pies unless two conditions hold together: there are fewer than 6 categories, and exact proportions matter less than rough comparison. Nine clubs fails the first condition. The stated reason is "Humans are bad at comparing angles," and the recommended replacement is a bar chart.

Switching to the ring does little. The skill rates donut charts as slightly better than pie charts but with the same fundamental issues, and it limits them to displaying a single KPI (key performance indicator) at most.